`/claude-api build-eval` is the command to run when a Claude API project has no eval. It builds one, which latency work depends on because no latency lever (a change meant to shorten the wait) is free. A change counts as a win only when the eval shows that quality held and a measurement shows that the wait fell. Without an eval, the effect of a change on quality goes unchecked.